A routing prompt that asks Claude for one label, such as "billing", looks as if it needs only a few output tokens. Many Claude models think by default, however, and that thinking counts against the response's length limit. With too small a limit, the response can end with no text at all. The fix on the Claude API is to leave room for thinking in `max_tokens`, however short the visible answer is.